One agent is struggling to plan conferences alone. The event-software team would like a lead agent to hand venue research, catering and speaker schedules to separate helpers, and their design sketch also includes an advisor. Everything must run on their AWS account.

Claude Managed Agents on Amazon Bedrock (beta) supports multiagent orchestration with a single type, `coordinator`. The `multiagent_20261001` type is not available there, and neither are advisors. The team should drop the advisor and build a coordinator that lists the three helper agents.

IAM roles need attention in this design. In a coordinator's session, subagents run as the session's role, not as their own agent's role. For sample requests that use the `coordinator` type, see AWS's "Add tools and skills" page. The general multiagent guide describes the Claude API, so its other options don't carry over.